A library catalogue assistant built on the Claude API can search for books, place holds and renew loans. Its developer tried one question, watched the search run properly and now plans to launch. Unit tests cover the three functions, but nothing yet checks how Claude uses them.

Those functions are tools in Claude API tool use, and tool interactions need testing of their own. The developer should verify that Claude uses the tools correctly in various scenarios, since a single successful prompt shows only one of them.

For this assistant, the scenarios could include a patron who gives half a title, a request to find a book and then hold it, a renewal that returns an error message, and a greeting that needs no tool. In each run the developer checks which tool Claude called, what inputs it supplied and what it did with the result.